A food bank coordinator has two things to put on a map: a file of pantry sites saved on her laptop, and a dataset that a partner group publishes at a web address and changes from time to time. She asks how Claude could bring in both.

The Felt Maps plugin on the Claude marketplace connects Claude to Felt, a platform for interactive maps, and has four upload and import tools:

```
upload_contents_to_map
prepare_file_upload
import_layer_from_url
refresh_url_layer
```

Two are named for uploads, `prepare_file_upload` and `upload_contents_to_map`, which is the side her pantry file falls on. The other two concern web addresses. The name `import_layer_from_url` matches bringing the partner's dataset in as a map layer, and `refresh_url_layer` matches refreshing such a layer later, after the partner changes the data.